**Where a Claude Desktop SSH time limit may be stored**

A network share can't hold the time-limit file for a Linux host serving Claude Desktop SSH remote sessions. It needs local disk or a container image, and when SSH logins begin inside a container, that container's `/etc` is the right place. The whole path must belong to root and be readable, yet not writable, by everyone else, which modes `0755` for folders and `0644` for the file satisfy. These rules govern `/etc/claude-desktop-ssh/settings.json` and each folder above it.